An infrastructure engineer for a fleet-maintenance assistant is writing setup scripts. The Claude workspace will store data in the company's own bucket, and Anthropic will encrypt data with the company's own key. To keep things tidy, he plans to create one key and use it in both places.

On Claude Platform, a workspace that combines customer-owned storage with a customer-managed key (CMEK) has two separate keys, and the same key shouldn't serve as both.

| Key | Created | Job |
| --- | --- | --- |
| Bucket's key | With the bucket, when you create the bucket and roles | Encrypts the bucket |
| Customer-managed key | In your key management service | Encrypts your data |

Only the customer-managed key gets attached to the workspace. His scripts should create the bucket's key alongside the bucket, then make a second key in AWS KMS, Google Cloud KMS, or Azure Key Vault to register with Anthropic.